A thinking block's `signature` is the key for deduplicating dropped blocks when measuring preserved thinking on the Claude API. Preserved thinking checks replayed reasoning against its conversation, and `drop_block` mode lists each dropped block in `input_transformations`. For every entry, follow its `path` to the block in the request body that was sent and record that block's `signature`; for a `redacted_thinking` block, record its `data`. The `path` itself makes a poor key, because truncation or compaction of the history shifts it and the same block gets counted again at its new index.